**As the Owner, I've created the tunnel and tokens in claude.ai. What exactly do I pass to the engineer, and how?**

For a Claude Enterprise MCP tunnel, give the engineer the **Tunnel ID** (it starts with `tnl_`) and the **Domain** (such as `abc123.tunnel.anthropic.com`). Send the connect token, and the setup token if one was needed, through your organization's secrets manager. The connect token lets a tunnel client receive any request for the tunnel, and the setup token lets its holder add or revoke a certificate authority on it.

If the engineer later asks for another install of the same tunnel, don't click **Create tunnel** again. Open the existing tunnel's page and create a new connect token named for that install.